**I oversee advisors in several offices and can't sit in on their conversations. Can Zocks show me how clients are being served?**

That is the purpose of conversation intelligence in Zocks, the AI assistant for financial advisors. As described in the Zocks listing on the Claude Marketplace, conversation intelligence shows which topics come up, how clients feel, and where service is thin. The view extends across every office and advisor. Zocks also says it gives a firm the evidence to coach the rest of the team to the standard set by its top advisors.